The Bajaj Finance connector for Claude handles more than loans. It shows the user's EMI Network Card limit, the card's status and its card details, where EMI is short for equated monthly instalment. The connector also answers questions about Bajaj Finance itself, in three areas named in its Claude marketplace listing: products, charges and eligibility. Users ask for both kinds of information in plain language.